At an insurance software vendor, developers log in with their Microsoft work accounts and use models on Microsoft Foundry. Lukas, who looks after the tenant, sees logins arriving from a terminal tool and wants to know which values the tool hands to Microsoft and what it gets back.

The tool is Claude Code, using in-app Entra ID sign-in under the company's Enterprise Admin Console settings. In Claude Code 2.1.345 and later, that sign-in sends the following to Microsoft at `login.microsoftonline.com`:

- the **Entra ID tenant ID**
- the **Entra ID client ID**
- the authorization code or device code of the sign-in
- the refresh token of the sign-in

In return, Claude Code receives an access token for Azure AI services. The token signs model requests, so Claude Code sends it on to the cloud provider, or to the provider's base URL if the admin set one.